Debugging an API project requires a baseline that has been confirmed to work, and an unverified one cannot serve that role. A developer keeps such a baseline by pausing after each addition, whether it is a tool, a data source or an MCP (Model Context Protocol) server, and putting a single question with a known answer to the running system. Work on the following layer starts only after that. This known-answer check is recommended by Claude Academy in its course "Building with the Claude API".